**Admin here. Want to stop homemade plugins in the skills folders from loading in Claude Code. Simplest way?**

Add a `skills-dir` entry to `blockedMarketplaces`, the managed blocklist for plugin sources:

```json
{
  "blockedMarketplaces": [
    { "source": "skills-dir" }
  ]
}
```

That entry keeps skills-directory plugins from loading. These are the plugins users keep in folders that carry a `.claude-plugin/plugin.json` manifest inside a skills directory. The block covers both locations: the user's `~/.claude/skills/` and a project's `.claude/skills/`. You don't need a separate entry for each location.